**Q: One of our engineers swears PagerDuty never paged her during last night's incident. Where in the API should I look first?**

Start with her notification rules at `GET /users/{id}/notification_rules`. These are ordered rules of the form "after N minutes, notify via contact method X at urgency Y." The pagerduty-api skill reference in Anthropic's claude-tag-plugins repository calls them the ground truth for "why didn't I get paged." The same path also accepts `POST`.

Since each rule points at a contact method, check those next. A user's phone, SMS, email and push contact methods are at `/users/{id}/contact_methods`, which supports both `GET` and `POST`.